The full Model Context Protocol (MCP) flow with Claude and a GitHub MCP server starts when a user asks, say, "What repositories do I have?" The application's server lists tools through its MCP client (ListToolsRequest, ListToolsResult) and sends the query plus tools to Claude. Claude decides to use a tool. The client sends a CallToolRequest, prompting the MCP server to call the GitHub API. Repository data returns as a CallToolResult, the application's server passes it to Claude, and Claude's final answer is delivered to the user.